A custom /forecast-scenarios skill, saved from a forecasting task with Claude, carries your driver tree, your scenario sensitivities and your memo format. Share it with teammates and every FP&A (financial planning and analysis) partner runs the same model the same way. Leadership then sees one consistent set of scenarios no matter who owns the number.